**Designing our schema around vaults. What hard limits should I plan for, and which fields are frozen after creation?**

Two constraints on Claude Managed Agents (beta) vaults matter for that design. First, a vault, which groups the credentials associated with an end user, holds a maximum of 20 credentials.

Second, the key that identifies a credential can't be edited. For MCP credentials the key is `mcp_server_url`, and for environment variable credentials it is `secret_name`. Pointing a credential at a different server URL, or exposing a secret under a different variable name, means archiving the existing credential and creating a new one. Secret values and `display_name` are different: those can be updated on the existing credential, as can `injection_location` on environment variable credentials.